**A desktop settings window that offers "Link your Claude organization"**

A desktop app may draw its Linked billing button with native controls and no web markup. That button still copies the web design of Claude Platform OAuth, which is in beta: the same light or dark colors, and the same measurements, scaled together when the size changes (the border and focus outline excepted). Screen readers should skip the logo, just as the web sample arranges with `aria-hidden="true"`, since the label identifies the button. The artwork for the logo comes from the file `claude-logo.svg`.